`SandboxSettings` is the Python Agent SDK's configuration type for sandbox behavior, used to enable command sandboxing and configure network restrictions programmatically. It is a `TypedDict` declared with `total=False`, so keys can be omitted. `network` takes a `SandboxNetworkConfig` for network-specific configuration, and `ignoreViolations` takes a `SandboxIgnoreViolations` that chooses which sandbox violations to ignore. Both of those default to `None`.

```python
class SandboxSettings(TypedDict, total=False):
    enabled: bool
    autoAllowBashIfSandboxed: bool
    excludedCommands: list[str]
    allowUnsandboxedCommands: bool
    network: SandboxNetworkConfig
    ignoreViolations: SandboxIgnoreViolations
    enableWeakerNestedSandbox: bool
```